Some files in the Claude Files API have no expiry, and Go code can recognize them from their metadata. The Anthropic Go SDK (1.65.0 or newer, calling `client.Files` without a beta header) represents that case with the zero `time.Time`. A program that needs to tell expiring files from non-expiring ones checks for this zero value in the `ExpiresAt` field.